**What a training-data privacy rights request covers**

A privacy rights request relating to Anthropic's training data is a request about personal data that may be contained in the material Anthropic uses to develop and train its AI models. Data obtained from public websites is one example of such material. This kind of request is distinct from changing model improvement privacy settings: Claude users who want to adjust those settings are pointed to separate guidance. Anthropic describes the request in its Privacy Center guidance for consumer products such as Claude Free, Pro and Max.